Can a company's security server edit a prompt on its way to Claude, perhaps replacing a word or blanking out a passage? For Claude Enterprise organizations the answer is no. The server can let the request proceed or stop it before it reaches the model, and neither rewriting nor redaction is supported. Developers building the AI security server should design around the two verdicts that Inference hooks accept, allow and deny.